A newly licensed advisor keeps running out of time in quarterly reviews, with the portfolio talk crowding out everything else. One model of a paced meeting appears in the fictional Miller sample, `miller-demo.md`, which shows `/pre-meeting` output in Anthropic's Claude for Financial Advisors plugin. Its Proposed Agenda is a numbered list for a 45-minute meeting, with minutes assigned to each item:

1. How the clients are feeling, including Casey's work news and the new grandchild (10 min)
2. The quarter, the equity drift, and whether to rebalance (15 min)
3. Roth conversion opportunity (10 min)
4. Open items: umbrella policy, 529 (5 min)
5. Next steps (5 min)

Personal news comes first. The sample's notes say Jordan has sounded anxious about market headlines and suggest leading "with the plan, not the portfolio." The household and its details are invented.